A family-office researcher adds a young company to her watchlist, and the very first lookup comes back with an error. The funding-digest skill in the S&P Global plugin (Anthropic's anthropics/financial-services repository) explains how to read that. When an identifier returns empty or an error from `get_info_from_identifiers`, the tool used to pre-validate names before funding queries, that name doesn't exist in S&P Global.

The name failing does not settle whether the company is covered, so the skill gives three alternatives to try:

1. The alias recorded in `references/sector-seeds.md`.
2. The company's legal entity name.
3. The `company_id` directly, an identifier shaped like `C_1829047235`.

These help because S&P Global resolves names to legal entities, and a brand name does not always match the entity on record.